Moving from OpenAI's GPT-4 to Claude 3.5 Sonnet took only a change of default model for one education company, because it had developed its own LLM (large language model) switcher. That is how CEO David James Clarke IV described the migration at Praxis AI. Claude was available to Praxis via the Amazon Bedrock API, and the company had first come across it in the AWS Generative AI Accelerator program.